`/claude-api migrate`, a subcommand of the `claude-api` Agent Skill, handles breaking parameter changes when it updates code for a newer Claude model. For Claude Opus 4.8 and Claude Opus 4.7, it removes `temperature`, `top_p` and `top_k`. Another example is the conversion of a thinking setting that has a token budget into adaptive thinking:

```text
thinking: {type: "enabled", budget_tokens: N}  →  thinking: {type: "adaptive"}
```